Whether a user is a lawyer is something Anthropic's commercial-legal plugin writes down during setup. It distinguishes three cases: a lawyer or legal professional, a non-lawyer who has access to an attorney, and a non-lawyer who has no such access. For a non-lawyer it also records an attorney contact, which may be a person's name, a team or an outside firm. Both entries sit under "Who's using this" in the practice profile, the file produced by the plugin's cold-start-interview skill in the claude-for-legal repository.